An MCP server whose tools list or search for records needs a way to hand back results in pieces and to keep each response within bounds. The SDK v2 quality checklist from Anthropic's mcp-builder skill addresses the size problem by having tools send fewer items so the output remains below `CHARACTER_LIMIT`. For paging, it has list and search tools use the pair `limit` and `offset` and include a `next_offset` value in what they return.